**Okay, so I type a request, get an answer and move on. A friend said that the AI fluency course describes some kind of loop instead. What loop?**

Your friend means the loop between Description and Discernment. In the AI Fluency Framework, taught in Claude Academy's AI Fluency for Students course, Description is the competency of communicating with an AI, and Discernment is the competency of critical evaluation. Both address product, process and performance. The two form a continuous feedback and improvement loop, so describing and evaluating keep feeding into each other and don't end after a single exchange. According to the framework, this loop is what transforms AI from a tool into a thinking partner.